**My personal Claude account was closed and I was emailed a link to my data, but it won't open. Can I just ask for a new export?**

You can't repeat the export yourself in this case. Normally an expired Claude export link is replaced by running the export again, but that option doesn't exist when the link was emailed because your personal account closed. If the link has expired or won't open, contact Support soon. Timing matters, because the export can't be sent again once the account's data is deleted. An owner of your organization may need to reach out on your behalf.